**Plugin changes that a timestamp check misses in Claude Enterprise**

A sync job for the Claude Enterprise Plugins API that watches only the plugin's modification time will overlook some events. New installation settings, new shares, and a scan verdict that arrives in `content_scan` with no other change do not move the timestamp. Storing a waiting version may not move it either; that version registers once it is served to members, so compare `latest_version_id` between runs to notice it. The timestamp does respond to a switch of served version, to the plugin becoming pinned, and normally to a newly stored version. This field is `updated_at`.